CodeRabbit builds on Claude to validate AI-generated code so that engineering teams can control what ships. Its agents write and test code, which means they need a safe place to run it. CodeRabbit runs these coding agents on Vercel, as Anthropic described in its September 23, 2026 article about Claude Marketplace customers.